Before counting on a chosen inference geography, a developer has to check both the model and the platform, because not every Claude model supports it and the platforms differ. The differences all involve the Mythos family. Claude Platform on AWS lists no Mythos model, Claude Models on Google Cloud (Anthropic managed) lists every model except Claude Mythos Preview, and the first-party Claude API lists them all. The feature in question is data residency, used through `inference_geo`.